Sofia leads a small team that ships a Rust command-line assistant for data engineers. She wants to offer users the newer Claude models in a settings menu and is unsure which library version knows their names.

Version 0.4.0 of the Anthropic SDK for Rust, released on 2026-12-21, is the one that added the models `claude-opus-5-6` and `claude-sonnet-5-6`. Moving the project to that release gives her team SDK support for both.

Two other additions came in the same entry and touch her code. One was the `schema_enforcement_failed` stop reason, a new value for why a response ended, so the place where her assistant handles stop reasons deserves a review. The other was thinking titles, which were added as a beta feature. Sofia should treat thinking titles as beta when she decides whether her tool uses them.